**What the offline Linux package of Claude Desktop on 3P contains**

Claude Desktop on third-party (3P) has an offline installer for networks that can't reach `downloads.claude.ai`. On Linux, that installer is a `.deb` file. It supports Ubuntu 22.04 or later, on x64 and Arm processors. Debian isn't supported, and no RPM package exists.

Three components ship inside the file: Claude Desktop itself, the Claude CLI binary, and the VM workspace bundle. The system packages that the app uses are not inside it. During the install, `apt` pulls them from the package mirror that the devices already use, so an administrator checks that the mirror carries each of them:

| Feature | System packages the mirror needs |
| - | - |
| Tasks | QEMU and UEFI firmware packages |
| The sandbox in Code sessions | `bubblewrap`, `socat` |
| SSH remote sessions | `openssh-client` |
| Saved sign-ins and keys | `gnome-keyring`, unless the device has KDE Plasma |

One item deserves a note. The list of QEMU and firmware packages for tasks also names `virtiofsd`, but the offline package makes it optional. On a device without `virtiofsd`, Claude's virtual machine uses the copy that comes in the package. That holds even when the readiness check reported `virtiofsd` as missing before the install.

Storage planning has two parts. The package occupies about 3 GB on the device. Separately, every user who runs tasks needs the amount of free space listed in the Claude Desktop system requirements, and that space must be in the user's home folder.